# Continuing the conversation after running MCP tools

Once all requested tools have run, the history has to record both what Claude asked for and what came back. In the Rust client from the MCP (Model Context Protocol) "Build an MCP client" tutorial (2026-07-28 docs version), Claude's blocks go back unmodified, and the results are grouped together: a reply that requested two tools is followed by one user message with two `tool_result` blocks, not by two messages.

```rust
messages.push(Message::assistant(content));
messages.push(Message::user(tool_results));
content = self.request_model(&messages).await?;
```

The unmodified reply is wrapped by `Message::assistant`, the grouped results by `Message::user`, and `request_model` sends the updated history.